**Q: Travel bot on the Messages API. Claude has to hit my `check_fares` tool and not just reply, but the fare lookup is slow. Options?**

Two Messages API features apply, one to each problem.

Forced tool use makes Claude call a tool instead of answering directly. It can require a tool call in general or name one specific tool, which in your case would be `check_fares`.

Async tools address the delay. Your application answers the slow tool call right away, Claude keeps working, and you send the tool's result when it is ready. Claude is therefore not left idle while the fare lookup runs.